**I'm parsing Messages API responses from Claude Opus 5.5 and searching for a "progress" block type. Where do progress updates actually show up?**

Look among the thinking blocks. A progress update, the short note Claude writes between tool calls, comes back as its own block of type `thinking`, positioned right before the tool call that it introduces. If Claude is about to call a `read_file` tool on session.py, the note about checking session.py sits directly ahead of that `tool_use` block in the content.

That block is empty by default. To get its text, set `thinking.display` to `"updates"` and send the `thinking-display-updates-2026-08-18` beta, since this display setting is in beta. In Python, the note is then in `block.thinking`.